**Common mistake: the pilot script ends one call too early (Plugins API, Python SDK)**

A Claude Enterprise team piloted an organization-owned plugin with one group. It found the group's `rbac_group_` ID through `GET /v1/organizations/rbac_groups` (scope `read:rbac_groups`), left the organization-wide installation value at `not_available`, and gave the group `available` with `POST /v1/organizations/plugins/{plugin_id}/installation_settings/{target}`, using the group's ID as `{target}`. A value such as `auto_install` would have limited the plugin to the group in the same way.

At launch the team ran this script and nothing else:

```python
import anthropic

client = anthropic.Anthropic()

setting = client.organization.plugins.installation_settings.update(
    "organization",
    plugin_id="plugin_01Hq3vX8kZcN2mB7pR4tY9wL",
    installation_preference="required",
)

print(f"plugin_id: {setting.plugin_id}")
print(f"installation_preference: {setting.installation_preference}")
```

The call itself is correct. `update()` receives the target first, positionally, and `"organization"` means the whole organization. `plugin_id` and `installation_preference` follow, and the returned setting exposes both.

**What went wrong.** The pilot members stayed on `available`. For a group's members, the group's own setting takes the place of the organization-wide value, and the two are not combined. The printed output gave no hint, because it reports only the setting just written.

**The fix.** After the organization-wide value is set, remove the group's setting:

```
DELETE /v1/organizations/plugins/{plugin_id}/installation_settings/{target}
```

Here `{target}` is again the group's ID. The group then follows the organization and its members get `required`. The `DELETE`, like the `POST`, needs an Enterprise Admin API key with `write:plugins`.